**Decision guide: is "AI Fluency for small businesses" the right Claude Academy course to start with?**

*Does your role fit?* The course is written for small business staff who work in customer interactions, back-office management, supply chain operations, or leadership. It shows how the 4D Framework (Delegation, Description, Discernment, and Diligence) applies to common small business tasks, and it considers what implementing AI across a whole small business means. A person in any of those four areas belongs to the intended audience.

*Do you want a deeper grasp of the foundations?* If so, take "AI Fluency: Framework & Foundations" first. The small business course touches the foundational AI Fluency concepts only lightly, and participants who want deeper understanding should finish the Framework & Foundations course before they begin the small business curriculum.

*Have you already completed Framework & Foundations?* The small business course is then a continuation of it. Anthropic built it on that earlier course and adapted the material to a setting where limited resources, business accountabilities, and customer experience raise their own considerations for working with AI.

*Do you have a tool to practice with?* Access to an AI chat tool is recommended for the hands-on practice. The examples are shown in Claude.ai, but Claude.ai is not required, because any chatbot will work.

A back-office manager who is new to AI Fluency and wants a thorough grounding would therefore complete Framework & Foundations, arrange access to Claude.ai or another chatbot, and then start the small business course.